**Q: `ultrathink` stays plain text in my Claude Code prompt, no rainbow. How do I fix it?**

Rainbow coloring signals that the keyword can raise the turn to `xhigh` effort. If it's missing when you start a new turn, try these fixes:

- Retype the word outside quotes, brackets, a path, or a command, in a prompt that doesn't start with `/`.
- Run `/model` and switch to Opus 5.5 or later, Sonnet 5.5 or later, Haiku 5.5, or Fable 5.1 or later.
- Unset the `CLAUDE_CODE_EFFORT_LEVEL` environment variable if it's set below `xhigh`.
- Raise your own `maxEffortLevel` setting, which caps effort, to `xhigh` or above.
- If your organization has an effort limit, ask an organization admin to raise it.